**Q: I've used market data feeds for years, and I assume Lukka's connector for Claude describes only the markets and leaves the venue as a bare name. Is that so?**

It isn't. In Lukka Prediction Markets Data MCP, a connector listed in the Claude marketplace, each venue carries four attributes of its own: its Lukka VASP identifier, its classification, its jurisdiction and its quality grade. VASP is the usual abbreviation for virtual asset service provider. A venue is a platform where prediction markets are listed, and the connector covers several, including Kalshi and Polymarket. These venue attributes come in addition to market-level data such as pricing, open interest and traded volume. Lukka, the company behind the connector, is a digital-asset data company serving institutional clients.